**The `trigger` field of `compact_20260112`**

`trigger` sets the point at which threshold compaction, a beta Claude API feature, summarizes older context during an ordinary Messages API request. It is an object with `type` set to `"input_tokens"` and a numeric `value`, placed inside the `compact_20260112` edit. This Python request to `claude-opus-5-6` compacts at 100,000 input tokens; `messages` is the conversation list.

```python
response = client.beta.messages.create(
    betas=["compact-2026-01-12"],
    model="claude-opus-5-6",
    max_tokens=16000,
    messages=messages,
    context_management={
        "edits": [
            {
                "type": "compact_20260112",
                "trigger": {"type": "input_tokens", "value": 100000},
            }
        ]
    },
)
```